A working, attractive prototype has become easier than ever to vibecode, but supporting non-developers as they ship production software on a platform is a separate engineering problem. That argument opened the description of a Code with Claude talk by Lovable's Cofounder and CTO, Fabian Hedin. The claim was the description's framing for the session "How Lovable vibecodes production software at scale", where Hedin discussed running Claude reliably at consumer scale.